A 10-second idle timeout is too short for streaming strict tool use or structured outputs from Claude Opus 5.6. Output comes in bigger pieces, and the wait between events can reach 30 seconds. The second streaming change concerns incomplete tool calls, which must be dropped: they are not executed and not returned to the API. The stream that carries one can finish with an `error` event. An incomplete call is recognized by its missing `content_block_stop` event.